# Design Note: Collisions, the Root and Missing Paths in a Claude Memory Store

**Context.** Our application uses the Claude API memory tool (`memory_20250818`, stable, no beta header), through which Claude requests operations on persistent files under `/memories`. We run those requests in our own handler, so we define what happens at the edges. The rules here are independent of SDK language.

**A `create` on an existing file.** Claude's tool description says that the command "creates or overwrites" a file, so these calls will reach us. Two implementations are valid. The reference behavior returns `"Error: File {path} already exists"`, and the alternative replaces the file. We chose the reference error.

**A `rename` onto an existing destination.** This command moves or renames a file or directory:

```json
{
  "command": "rename",
  "old_path": "/memories/draft.txt",
  "new_path": "/memories/final.txt"
}
```

Unlike `create`, it is specified not to overwrite. If `final.txt` is already present, we return `"Error: The destination {new_path} already exists"`. Otherwise the move happens and the result is `"Successfully renamed {old_path} to {new_path}"`.

**The memory root.** Claude is told in the tool description that `/memories` itself cannot be deleted or renamed. Our handler enforces this by rejecting a `delete` whose `path` is the root and a `rename` whose `old_path` is the root.

**Paths that do not exist.** One shared message would depart from the recommended strings, so we keep them per command. The `view` command answers `"The path {path} does not exist. Please provide a valid path."`, and `str_replace` uses that text with `Error: ` in front. Both `insert` and `delete` use the shorter `"Error: The path {path} does not exist"`. For `rename`, the message names the missing source: `"Error: The path {old_path} does not exist"`.